Nightly eval jobs for a grocery-substitution recommender leave their results as one big log per date. A developer began writing a shell script to shuffle everything into a new folder tree just to get a readable report.

Rearranging files is avoidable. The built-in path of the hillclimb eval report suits data laid out like `.claude/hillclimb/<flow>/`, where `<flow>` is the flow's directory name. For any other layout, write a function that reads the data as it stands and returns a dict matching the hillclimb state schema (v2). The required top-level fields are `metrics`, `variants` and `examples`, and each example needs `id`, `prompt` and `results`. Pass that dict straight to the renderer:

```
render.render(state)
```

Here `state` is the dict the custom function returned. The `build-report.mjs` script makes the same call in a one-liner and serves as the model to copy. The renderer accepts the state wherever it originated.